A board-game café checks table availability with its own code, and the function returns a plain sentence. The developer needs to wrap that sentence so the reservation agent knows which request it answers.

In Claude Managed Agents the wrapper is a `user.custom_tool_result` event with three fields. `type` names the event. `custom_tool_use_id` holds the ID of the `agent.custom_tool_use` event that requested the function, a value like `"sevt_abc123"`. `content` is an array of blocks, so the sentence goes into a text block. With the TypeScript SDK:

```typescript
await client.beta.sessions.events.send(session.id, {
  events: [
    {
      type: "user.custom_tool_result",
      custom_tool_use_id: "sevt_abc123",
      content: [{ type: "text", text: "Table 4 is free at seven." }],
    },
  ],
});
```

The ID field is easy to confuse with a similar one. A result uses `custom_tool_use_id`, while `tool_use_id` belongs to `user.tool_confirmation`, the event for approving or denying a call.